`/email-sequence` is the Marketing plugin's command for designing and drafting multi-email sequences in Claude. A sequence comes with full copy, timing, branching logic, exit conditions and performance benchmarks. The kinds of sequence it is meant for include onboarding, lead nurture, re-engagement and win-back, according to its listing in the Claude plugin marketplace.